Volunteers at a food bank claim mileage through an agent on the Claude API, and a coordinator must agree to each claim. The request to the coordinator is an async tool, with a result that can arrive much later than the call. The developer's home-made gate was an "approved" flag that Claude passed to the payout tool.

That flag proves nothing, since Claude supplies it and may have been misled by text that imitates the approval. The application should refuse the payout call until its own records show that the approval passed.

How those records get filled matters as much as the check. Only the approver or the checking system itself should write to them, here the coordinator's approval screen. Nothing that Claude sends and no text that a tool passes on, such as a forwarded email, should mark a claim as approved.